Kenji has just joined a robotics team. He starts Claude Code in his terminal, a browser tab opens, and it asks him to approve a sign-in to his company's organization. Before clicking, he wants to know what the approval gives the tool.

His company manages Claude Code in the terminal from the Enterprise Admin Console. Once a developer approves in the browser, Claude Code receives a token with read access to two things: the developer's profile, and the Claude Desktop configuration that applies to that developer. The configuration includes the organization's **Connection** settings, which name the inference provider or gateway.

The token can't run a model. Claude Code uses it to fetch Kenji's settings from `api.anthropic.com`, while model requests go to the company's provider or gateway as long as the terminal uses the connection.